Anyone in a Slack channel can follow how a task handed to Claude was planned, how it progressed and how it ended, simply by reading the thread. This open way of working is how Claude Tag normally behaves. Visibility narrows when the request ran on a member's own personal connectors. Channel members then see just the posted result, and the step-by-step detail stays in a session accessible to that one member alone.